**Failing and passing forms in a TRES Finance ledger URL**

Before handing over a link to the TRES Finance ledger's Transactions tab, the tres-ledger-link skill (TRES Finance plugin for Claude Code) has Claude run it through a 10-point validation checklist, Step 4 of the skill. A rule that fails must be fixed first. The table contrasts forms that fail with forms that pass.

| Check | Fails | Passes |
|---|---|---|
| Path | a tab suffix or `?id=...` | exactly `/ledger` |
| Spaces | `Custom date` | `Custom%20date` |
| Multi-select values | `?platforms=ethereum&platforms=bsc` | `?platforms=ethereum,bsc` |
| Boolean filters | any `=false` | the parameter left out |
| Platform case | `ETHEREUM` | `ethereum` |
| Other enum IDs | `Spam`, `crypto` | `SPAM`, `CRYPTO` |
| Spam activity | `activities=SPAM` alone | `activities=SPAM&showSpam=true` |

Casing follows two rules. Values of `platforms` are lowercased, whereas all remaining enum IDs match the schema. Display names never substitute for enum IDs where the dashboard expects IDs.

The spam row exists so that the link is self-contained: whenever `SPAM` is among the `activities` values, `showSpam=true` accompanies it.

Two further checks depend on the user's request as well as the URL text. One confirms that no filter appears unless the user asked for it. The other concerns `transactionHash`: the dashboard disregards date filters when a hash is set, so a request that mentions both a hash and a date calls for a warning to the user.